**Q: Claude for M365 telemetry: where are model, token counts, and why a reply ended?**

They are on the `agent.stream` span, which the Office add-in sends to your custom OpenTelemetry collector for each model API call of the main conversation. Its attributes include:

- `model`: the model ID used
- `max_tokens`: the maximum output tokens requested
- `agent.message_count`: messages in the conversation when the stream started
- `input_tokens` and `output_tokens`: tokens billed
- `stop_reason`: `end_turn`, `tool_use`, `max_tokens`, and similar

Note that `max_tokens` is both an attribute name and a possible value of `stop_reason`. Sending this data to your own collector is available to Claude Enterprise organizations and to direct-provider deployments on Amazon Bedrock, Google Cloud Vertex AI, Microsoft Foundry, or an LLM gateway.